# `DirectoryAddedHookInput` in the TypeScript Agent SDK

`DirectoryAddedHookInput` is the input type of the `DirectoryAdded` hook event in the TypeScript Agent SDK. Its `directory` field holds the absolute path of the directory that was added. Its `source` field says how the addition happened: `"slash_command"` means the `/add-dir` command did it, and `"register_repo_root"` means the SDK control request did it.

```typescript
type DirectoryAddedHookInput = BaseHookInput & {
  hook_event_name: "DirectoryAdded";
  directory: string;
  source: "slash_command" | "register_repo_root";
};
```